`RotateWebhookSecret` belongs in every AWS IAM deny that is meant to stop all webhook writes on Claude Platform on AWS. It governs regeneration of a webhook's signing secret (`POST /v1/webhooks/{id}/regenerate_signing_secret`), a write that the other three write actions do not cover. The full list of actions to deny for the `/v1/webhooks` routes is:

```text
aws-external-anthropic:CreateWebhook
aws-external-anthropic:UpdateWebhook
aws-external-anthropic:DeleteWebhook
aws-external-anthropic:RotateWebhookSecret
```